A quiz-grading script written by a teacher, Oyelaran, expects Claude to answer with a letter, but replies often open with a sentence of explanation that his parser trips over.

Prefill in the beta Claude Messages API addresses this. If the last entry in `messages` has the `assistant` role, the response continues immediately from that content, which constrains part of the answer:

```json
[
  {"role": "user", "content": "What's the Greek name for Sun? (A) Sol (B) Helios (C) Sun"},
  {"role": "assistant", "content": "The best answer is ("}
]
```

The response picks up right after the open parenthesis.

Not every model supports prefill. On a model without it, a `POST /v1/messages` request that ends with a partial `assistant` response returns a 400 error, so he should confirm that his chosen model supports prefill before relying on it.